A person on a consumer Claude plan who wants to revisit an earlier privacy choice is not limited to a particular moment for doing so. Control stays with the user, and changes can be made whenever the user wishes. On Claude Free, Pro and Max, and for Claude Code use under those plans, the place for such changes is the user's privacy settings, which Anthropic says remain adjustable at any time.